After working out which habits her newsroom lacks, Helen, a features editor, starts drafting a long note to Claude in the story-planning channel. She keeps rewriting it, unsure how to turn a list of gaps into a request that Claude can act on.

She doesn't have to compose it from scratch. The team-habits checklist in the Claude Academy course "Introduction to Claude Tag" builds that message for her. The condition is that every row has an answer, so Helen goes through the full list for the story-planning channel, ticking what the team already does and marking "no" where it doesn't. Once the last row is answered, the checklist produces a message that she posts to Claude in that same channel, to get the remaining habits started with her.